# How to set up the ChEMBL connector in Claude and Claude Code

The ChEMBL connector gives Claude access to EMBL-EBI's ChEMBL database, a manually curated collection of drug-like bioactive molecules, their biological targets, and quantitative activity measurements. The integration depends on Claude's ability to use remote connectors. The setup steps differ by role.

## Organization owners on Team and Enterprise plans

1. Navigate to Admin settings > Connectors.
2. Click "Browse connectors".
3. Click "ChEMBL".
4. Click "Add to your team".

## Individual Claude users

1. Navigate to Settings > Connectors.
2. Find "ChEMBL".
3. Click "Connect".

The two paths start in different places. An owner begins in Admin settings and finishes with "Add to your team", while an individual begins in Settings and finishes with "Connect".

## Claude Code users

Claude Code picks up the connector from your Claude account, so the connection in Claude comes first.

1. Connect ChEMBL in Claude by following the steps above.
2. Sign in to Claude Code with the same Claude account. To switch accounts, run:

```
/login
```

3. Restart Claude Code.
4. Run the following command and check that ChEMBL appears in the claude.ai section of the list:

```
/mcp
```

If the connector isn't shown there, select "Show unused connectors" at the end of the claude.ai section.